`ANTHROPIC_BASE_URL` redirects the Claude Platform `ant` CLI to a different API host, and the `--base-url` flag does the same job on the command line. The variable is ignored in one case: the latest version of `ant`, a command that passes `--profile` to select a stored profile, and no key or token piped in. API requests then choose their host in this order:

1. `--base-url`, if it was passed.
2. The profile's `base_url`.
3. `https://api.anthropic.com`, if the profile has no `base_url`.